Hana, a product manager, dislikes delegating an investigation and then hearing nothing for an hour. When one engineer works privately with an AI assistant, the rest of the team can't tell what was asked, what was tried, or how far along things are, so she keeps pinging for updates.

Claude Tag, available in Slack on Team and Enterprise plans, makes the progress public. After someone mentions `@Claude` in a channel with a task, Claude posts a checklist in the thread and reports steps as it goes. An investigation might show "Done: Reproduced the slow query locally" followed by "In progress: Opening a pull request with the fix…". The request, the checklist, and the result all stay visible to the channel, so Hana can open the thread and read the status herself.